An opening request and a mid-tool follow-up have the same shape in Claude Managed Agents (beta) with async tools, so one Python function covers both. Each is a `user.message` event containing a text block:

```python
def send_message(text):
    client.beta.sessions.events.send(
        session_id,
        events=[{"type": "user.message", "content": [{"type": "text", "text": text}]}],
    )

send_message("Deploy main to staging.")
# Later, once the deploy tool has started in the background:
send_message("While that runs, draft the release note.")
```

Only the string and the timing differ between the two uses of this `send_message` helper.